The morning after a colleague changed something in the key management service (KMS), a retail chatbot team's admin script starts getting `500` errors when it fetches one alert receiver's settings. Alerts to that receiver have stopped too.

The receiver is an organization webhook endpoint, part of a Claude API beta (header `webhooks-2026-10-07`). Anthropic stores such endpoints in the default workspace, which here uses a customer-managed encryption key. As soon as that key encrypts any value of an endpoint, whether `name`, `description`, or the signing secret, the endpoint depends on the key. One value is enough, so a single earlier update creates the dependency.

While Anthropic can't use the key, deliveries and requests that need it fail, and requests usually return `500`. The team should therefore look at the key in its KMS and make it usable again. Deliveries resume once Anthropic can use it.